**`platform_telemetry_destination_deleted`**

`platform_telemetry_destination_deleted` is an activity type in Anthropic's Compliance API that records the deletion of a telemetry destination. `GET /v1/compliance/activities` returns it as a `PlatformTelemetryDestinationDeleted` object. The `telemetry_destination_id` string identifies the destination that was deleted, and the object also has an `actor`. The fields `id`, `created_at`, `organization_id` and `organization_uuid` are optional.